A market research service asks Claude to generate and process a large survey dataset. Sometimes the reply arrives with the job half done, and the developer's code treats it as a failure and restarts from the beginning.

The response's `stop_reason` explains what happened. Agent Skills, folders of instructions, scripts and resources that run through the code execution tool in the Claude Messages API, can perform operations that need more than one request. A stop reason of `pause_turn` means the API paused a long-running Skill operation. Sending the response back unchanged in a subsequent request lets Claude continue its turn. In the Anthropic Python SDK:

```python
if response.stop_reason == "pause_turn":
    messages.append({"role": "assistant", "content": response.content})
```

The service then calls `client.messages.create` again with the extended `messages`. That request includes the code execution tool and carries `response.container.id` in the same `container` object as the Skills, which keeps the files already produced.